**Pre-flight checklist for a machine that will call the EFS storage endpoints**

Run through these items on any workstation or build runner that uses an Anthropic SDK to register, check or attach an Amazon S3 bucket for customer-owned storage. That feature belongs to Enterprise Frontier Safeguards (EFS), which is in beta, and it keeps a workspace's Sealed Safety Data in your own cloud account.

1. **Obtain the right credential.** Each of these Admin API requests needs an access token with the `org:admin` scope, and the account behind the token must hold the admin role.

2. **Arrange the environment.** Put the token in `ANTHROPIC_AUTH_TOKEN` and remove `ANTHROPIC_API_KEY`. An SDK that finds both variables sends the API key and leaves the token unused.

   ```bash
   export ANTHROPIC_AUTH_TOKEN="<your org:admin access token>"
   unset ANTHROPIC_API_KEY
   ```

3. **Plan for expiry.** These tokens are short-lived. A 401 error means it is time to get another one.

4. **Sort the requests by header.** The SDK supplies your credential and the `anthropic-version` header without being asked. On requests for External Storage, Anthropic's record of your bucket, it adds `anthropic-beta: efs-2026-10-01` as well. Workspace requests that set `inference_data_privacy`, attach and detach among them, don't get that beta header automatically, so your code must hand `efs-2026-10-01` to the SDK.

5. **Rust only: enable the feature.** The Admin API methods of the Rust SDK have to be switched on:

   ```bash
   cargo add anthropic --features admin
   ```

6. **Rust only: check the error handling.** A Rust error's text leaves out the response body. Code that needs the error code of a refused request calls `error_code()` on the API error.